**Passing user input into a Claude Code skill**

When a user invokes a Claude Code skill with extra text after its name, the skill's instructions need a spot to receive that text. Typing `/deploy staging`, for example, hands the skill the value "staging". Everything passed arrives together as one string, inserted wherever SKILL.md contains a particular placeholder, as in the line `Generate tests for: $ARGUMENTS`. As the claude-code-setup plugin's skills reference in anthropics/claude-plugins-official documents, that placeholder is `$ARGUMENTS`.